**Q: What's the proper way to get "H2O" with a lowered 2, or "x squared" with a raised 2, into a ReportLab PDF?**

Anthropic's `pdf` skill in the anthropics/skills repository uses ReportLab's XML markup tags inside `Paragraph` objects: `<sub>` for subscripts and `<super>` for superscripts. It avoids Unicode subscript and superscript characters, which the built-in fonts render as solid black boxes.

```python
from reportlab.platypus import Paragraph
from reportlab.lib.styles import getSampleStyleSheet

styles = getSampleStyleSheet()

# Subscripts: use <sub> tag
chemical = Paragraph("H<sub>2</sub>O", styles['Normal'])

# Superscripts: use <super> tag
squared = Paragraph("x<super>2</super> + y<super>2</super>", styles['Normal'])
```

Text drawn on a canvas, rather than placed in a `Paragraph`, is handled differently. There the skill says to adjust the font size and position manually instead of using Unicode subscripts or superscripts.